**When the `office_agents/google_*` values began**

`office_agents/google_docs`, `office_agents/google_sheets` and `office_agents/google_slides` are `product_surface` values that the Compliance API started recording on October 5, 2026. On local sessions (Claude Enterprise), `product_surface` comes from the session's most recent activity. A session in a Claude add-in for Google Docs, Sheets or Slides whose latest activity fell on or before that date can therefore show plain `office_agents`. It switches to the matching Google value if the user works in that session again.